Organization webhook endpoints in the Claude API are webhook endpoints that belong to an organization instead of to one of its workspaces. They are in beta, reached with the header `anthropic-beta: webhooks-2026-10-07`, and they are not available to organizations with HIPAA readiness enabled. That exclusion applies to the feature and so to operations on it, such as `GET /v1/organizations/webhooks/{webhook_endpoint_id}`.